About a third fewer asks before starting email, calendar, and document-related work was the reduction Anthropic reported for the December 2026 release of its proactive work agent. The change answered two problems that Anthropic saw in the research preview, where the agent sometimes surfaced matters that needed no attention or sought approval for routine tasks too frequently. Requests for a decision now arrive with a recommendation attached. The agent is Claude Duet, whose default model is Claude Opus 5.5.